**Q: If one join succeeds end-to-end, have I passed the quick tests in the Zoom plugin's Video SDK Android runbook?**

Only one of the three. The preflight runbook, part of the partner-built Zoom plugin in `anthropics/knowledge-work-plugins`, calls these short tests "quick probes", and a successful join covers the first of them. The complete set is:

- Token issuance and the join flow succeed once, end-to-end.
- Audio and video publish-subscribe operations complete with the expected callbacks.
- Leaving and rejoining works without leaked listener or stream state.

The probes come after the runbook's five confirmation checks and just before its fast decision tree, which maps a failing symptom to a likely cause.